**Q: Our company already has an LLM gateway that other tools use. Do we have to set up Claude apps gateway to get Claude Code behind a proxy?**

No. Claude Code can be routed through an LLM gateway product your organization already runs, and that is an alternative to Claude apps gateway. An LLM gateway sits between Claude Code and your model provider and forwards the requests. The requirement is that the gateway exposes an API format Claude Code supports; any gateway that does so works. Deploy the product by following its own documentation, then complete the Claude Code side of the setup. Anthropic doesn't endorse, maintain, or audit third-party gateway products, and it doesn't support routing Claude Code to non-Claude models through any gateway.